Network, tooling, or compliance requirements are the three grounds Anthropic names for running Claude Code sessions on an organization's own compute instead of using the hosted offering. An organization that takes this route must also have a team that owns both setup and upkeep, Anthropic says. The feature meant for such teams is self-hosted environments, a public beta as of Aug 6, 2026.